# Decision guide: which Claude compliance activity type answers the question

The Claude API endpoint `GET /v1/compliance/activities` accepts an `activity_types[]` filter, which cannot be combined with `exclude_activity_types[]`. Choose the type from the question being asked.

**"Did a skill gain a new version?"** Filter on `claude_skill_version_created`. The new version's number is in `skill_version`, and `scope` is "organization", "personal" or "unspecified". The fields `skill_id`, `skill_name` and `owner_user_id` are optional, so a report cannot count on them. A skill that works as a plugin is recorded as `claude_plugin_version_created` instead.

**"Was a skill version allowed despite its security scan?"** Use `claude_skill_security_scan_override_updated`. It is written when an administrator allows a skill version regardless of the scan's verdict, and also when that allowance is revoked, so the type alone does not say which of the two happened; `action` does. For a skill that works as a plugin, the equivalent type is `claude_plugin_security_scan_override_updated`.

**"Who could answer an in-app survey?"** Read `claude_survey_created`, which marks an organization admin launching a survey to its chosen audience. The survey may open right away or at a scheduled start time. A true `all_members` means that it was opened to every member of the organization. A false value limits it to members who belonged to any selected group, department or cost center at launch.

**"Was a survey ended early?"** Look for `claude_survey_closed`, identified by `survey_id`. It covers an organization admin closing the survey before its end date. No event marks a survey that reaches its end date.